"Who You'll Hear From, and When" is the third numbered part of the "What to Expect" template in the prospect-intake skill of Anthropic's Claude for Financial Advisors plugin. It gives the prospect a point of contact and a timeline. Each placeholder carries an instruction for Claude to get the value from the advisor and never make it up:

```markdown
**Point of contact:** [name — ask the advisor, don't invent] · **Timeline:** [advisor-provided timeframe — ask the advisor, don't invent]
```